**Worked example: what a contractor receives from Claude apps gateway policies**

The `managed` block of `gateway.yaml` holds policies keyed on identity provider groups or email domain. The `match: {}` catch-all acts as a base layer: any key that a specific policy leaves unset is inherited from it. This configuration has one role policy placed above the catch-all.

```yaml
managed:
  policies:
    - match: { groups: [eng-contractors] }
      cli:
        availableModels: [claude-sonnet-4-6]
        permissions: { deny: ["WebFetch"] }
    - match: {}
      cli:
        availableModels: [claude-opus-4-8, claude-sonnet-4-6, claude-haiku-4-5]
        enforceAvailableModels: true
        permissions: { deny: ["WebSearch"] }
```

A member of `eng-contractors` ends up with these settings:

| Key | Merge rule | Result |
| - | - | - |
| `availableModels` | Replace | `claude-sonnet-4-6` |
| `permissions.deny` | Union | `WebFetch`, `WebSearch` |
| `enforceAvailableModels` | Inherited | `true` |

**Replace.** Allow-lists do not combine, so the contractor loses Opus 4.8 and Haiku 4.5. `permissions.allow` follows the same rule.

**Union.** The base's `WebSearch` denial stays in force alongside the policy's `WebFetch` denial. The union rule also covers `permissions.ask`, `disabledMcpjsonServers`, `deniedMcpServers`, `blockedMarketplaces`, `deniedModels` and the `hooks` event-type arrays.

**Inherit.** The contractor policy never mentions `enforceAvailableModels`, yet receives it. The setting makes the Default option in Claude Code's `/model` resolve inside the policy's own list, which for a contractor contains only Sonnet 4.6.

A further rule would apply if both policies set `env`, `modelOverrides` or `skillOverrides`. These record-typed keys shallow-merge: the role's keys override the base's, and the remaining base keys carry over. Because of inheritance, each role entry needs to list only its differences from the organization default.